Keeping the HTTP connection to the Claude Messages API alive with server-sent events is the job of the streaming call in each Anthropic SDK, and its name depends on the language. Rust code uses `.create_stream()`, PHP code uses `->createStream()`, and Go code uses `.NewStreaming()`. Java and C# differ only in capitalization, with `.createStreaming()` and `.CreateStreaming()` respectively. Apart from those five languages, the method is named `.stream()`.